**Q: Is the `thinking` field in the Claude Messages API for turning reasoning on or for turning it off? I've seen it used both ways and I'm confused.**

It does both jobs. Thinking is on by default in the Messages API, so one use of the field is switching it off:

```text
thinking: {"type": "disabled"}
```

That value takes effect only on models that accept it, and just a few models let you turn thinking off. Lowering effort, the setting for how many tokens Claude spends on a response, is the better first step.

The opposite use applies where thinking is off by default. There, you set `thinking` in the request to turn it on. Which case you're in depends on the model, since each one has its own default and its own accepted values.